**`compaction_control` in the CLI and the Rust SDK**

`compaction_control` is a tool runner parameter for client-side compaction (summarizing a long history in the SDK), and neither the CLI nor the Rust SDK for the Claude API can use it. The CLI includes no `tool_runner` helper, and the Rust SDK has no tool runner at all. From the CLI, use server-side compaction, which needs no SDK-side integration. In Rust, use server-side compaction at a token threshold.